**Okay, I've interrupted the agent and had a think. How do I now say "carry on" or "drop it" to the background workflows?**

You tell the agent in a `user.message`. In Claude Managed Agents (beta), an interrupt ends no workflow run (an execution of a multi-agent program that the agent wrote), and the runs might be waiting for a message asking the agent to continue them. Asking it to stop them instead ends each with `result` `{"type": "stopped"}`.

```python
client.beta.sessions.events.send(
    session_id,
    events=[{
        "type": "user.message",
        "content": [{"type": "text", "text": "Continue your workflow runs."}],
    }],
)
```

Before sending this Python call, check the stop reason, because two states return 400. If the session is `idle` with `requires_action`, answer the waiting tool calls first, although a session with async tools can accept the message. With `budget_reached`, raise or remove the budget first.